For Claude Fable 5.2, two situations on Claude Platform justify the choice. One is work that involves demanding reasoning or long-horizon agentic tasks. The other is an evaluation result: your evals on the newest Claude Opus model still fall short even at higher effort. Fable 5.2 has data retention requirements, and these must be checked before you try the model.